**Workshop plan: teaching Claude tool use with the calendar agent tutorial**

*Material.* Anthropic's "Build a tool-using agent" tutorial builds a calendar-management agent on the Claude API in five rings. Each ring is a standalone, runnable program that adds one concept to the one before it. The Python versions use `claude-opus-5-6`.

*Opening.* Participants run Ring 1, which has one tool (`create_calendar_event`), one user message, one tool call and one result. Ask what separates this hardcoded call from a production-shaped agent. The tutorial closes three gaps: the agent has to work with more than one tool, cope with parallel tool calls, and survive tool errors.

*Middle.* Rings 2 through 4 write the agentic loop by hand. The loop calls the API, runs whatever tools Claude requested, appends the results and repeats. Have participants point to each part of the protocol in their own code:

- the `stop_reason` check that keeps the loop going
- the `tool_use` blocks that carry Claude's requests
- the `tool_result` blocks that carry the program's answers
- the `tool_use_id` that pairs an answer with its request
- the `is_error` flag that marks a failed call

*Close.* Ring 5 is the destination. It introduces the tool runner, an SDK abstraction that Python reaches through the beta namespace as `client.beta.messages.tool_runner()`. The multi-tool handling, parallel calls and error handling built in the earlier rings all collapse into it. The runner calls the API, executes the tools and appends the results on the developer's behalf, and it handles error wrapping, result formatting and conversation management internally.

*Discussion prompt.* Ask participants to look for the five protocol parts in the Ring 5 program. None of them appears in the application code, whereas the manual loop of Ring 4 shows all five.